`executor`, `running`, `packages` and `stop` hold the background-call state of Anthropic's Python async tool loop example for the Claude Messages API. The `executor` is a thread pool for the slow work. Both dicts are keyed by `tool_use_id`: `running` maps to a future and `packages` maps to a package name, kept for the result of a call that fails or is stopped. The last object, `stop`, is a `threading.Event`.

```python
executor = futures.ThreadPoolExecutor()
running: dict[str, futures.Future[str]] = {}
packages: dict[str, str] = {}
stop = threading.Event()
```